**`ant beta:memory-stores delete` and its SDK equivalent**

`ant beta:memory-stores delete` is the CLI command that permanently removes a Claude Managed Agents memory store (beta). It corresponds to `DELETE /v1/memory_stores/{memory_store_id}` in the API and to `client.beta.memory_stores.delete()` in the Python SDK. The deletion covers the store, every memory in it, and every memory version, which is the change history used for auditing. Archiving is the narrower alternative: it only turns the store read-only and blocks attachment to new sessions.